**Q: My MCP proposal is a draft pull request with a `wg-support-needed` label. That means its status is `draft`, doesn't it?**

It doesn't, although the names are similar. Until a working group or the Core Maintainers agree to sponsor a Model Context Protocol (MCP) Specification Enhancement Proposal (SEP), it remains a draft pull request, a place to develop the idea in the open. It has not entered the SEP process, its `Status` header stays unset, and `wg-support-needed` marks it. The `draft` status applies only once there is a sponsor. After 180 days with no sponsor, the SEP is marked `dormant` and its PR is closed. Dormant is not a rejection: finding a sponsor and reopening the PR returns the SEP to `draft`.